"Waits on you" is a term for the state of a tool call in Claude Managed Agents sessions with async tools, a beta feature that lets the agent work while calls run. A call waits on you while it needs a confirmation or a result from your application. In a self-hosted sandbox, the term also covers a call that needs this from your worker.